The 1-hour cache duration in Claude prompt caching suits loops in which a person replies between turns. As a general rule for any model, choose it once about 1 gap in 20 or more between consecutive requests lasts from 5 minutes to an hour, provided few gaps exceed an hour. Claude Opus 5.5, Claude Sonnet 5.5, Claude Fable 5.1 and Claude Fable 5.2 have their own rules, which take precedence. Those rules cover keep-alive requests, extra calls that refresh the 5-minute cache and can cost less.